To run a script with a plain `python` command while developing the Anthropic SDK for Python, a contributor first activates the project's virtual environment manually with `source .venv/bin/activate`. This applies after the anthropic-sdk-python environment has been set up with `uv`, the tool the repository uses to manage dependencies. Without activation, the same script is launched through the `uv run` prefix:

```sh
$ uv run python script.py
```